An insurance-quote assistant written in Go lets a broker approve each tool call that a Claude Managed Agents (beta) agent proposes. On Go SDK v2 (Claude API version `2026-10-21`), the line that builds the approval event fails to compile because it passes one argument too many.

The surplus argument is `type_`. It named a required field with only one possible value, and v2 treats such fields as constants. The fix is to delete that argument from calls to these five union constructors:

* `BetaManagedAgentsEventParamsOfUserToolConfirmation`
* `BetaManagedAgentsEventParamsOfUserDefineOutcome`
* `BetaManagedAgentsDeploymentInitialEventParamsOfUserDefineOutcome`
* `BetaManagedAgentsMultiagentRosterEntryParamsOfBetaManagedAgentsAgents`
* `BetaManagedAgentsMultiagentRosterEntryParamsOfBetaManagedAgentsAdvisors`

The two roster constructors are also spelled differently depending on the release. In the latest Go SDK version they lose the final `s` and read `BetaManagedAgentsMultiagentRosterEntryParamsOfBetaManagedAgentsAgent` and `BetaManagedAgentsMultiagentRosterEntryParamsOfBetaManagedAgentsAdvisor`.